**`peek(messageAccumulator::accumulate)` in a synchronous pipeline**

`Stream.peek()` gives a `MessageAccumulator` (the Anthropic Java SDK helper that builds a `Message` from streamed events) a look at every event of a synchronous Claude API stream. The later `flatMap` stages narrow the events to content block deltas and then to text deltas, which get printed. Call `message()` afterwards.

```java
MessageAccumulator messageAccumulator = MessageAccumulator.create();

try (StreamResponse<RawMessageStreamEvent> streamResponse =
         client.messages().createStreaming(createParams)) {
    streamResponse.stream()
        .peek(messageAccumulator::accumulate)
        .flatMap(event -> event.contentBlockDelta().stream())
        .flatMap(deltaEvent -> deltaEvent.delta().text().stream())
        .forEach(textDelta -> IO.print(textDelta.text()));
}

Message message = messageAccumulator.message();
```